Luis, a freelance web developer, left Claude Code working on a long refactor and came back to an error. A tool call, which is Claude's request to do something such as edit a file or run a command, had arrived in a form that Claude Code could not parse. He considered writing a small script to resend the prompt automatically.

Claude Code does its own retrying for this failure. Version 2.1.307 (October 21, 2026) improved recovery from unparseable tool calls: Claude Code retries the call up to twice before it ends the turn with an error. Luis should run `claude --version` and update if he is below 2.1.307. The retries are capped at two, so a turn can still end with an error when both of them fail.